**Q: Surely a date-range total for chat projects is just the daily numbers added together?**

Only for some fields. Sending `starting_date` to the Claude API's Get Chat Project Usage endpoint (`GET /v1/organizations/analytics/apps/chat/projects`, Claude Enterprise, `read:analytics` scope) enables rollup mode, which aggregates a whole range into one row per entity. Counters that can be added are summed over the days. A distinct count is never summed where that could count something twice.

What a field holds for the range depends on the field. It may be recomputed exactly over the window, approximate with typical error below 2%, or null. Creation-event counts are summed per day, and that sum is exact because their daily values cannot overlap. `distinct_user_count`, for example, is recomputed exactly.